Sofia, a mobile developer, set up her error-monitoring service on claude.ai some time ago, yet Claude Code in her app's repository has none of its tools. She tries adding the service again from the terminal and reads `A connector at that address is on your claude.ai account, but Claude Code can't use it`.

This message comes from `claude mcp add --web`, the Claude Code command that adds a remote MCP (Model Context Protocol) server to claude.ai as a connector. The connector already exists, and the command stops there.

Her next step is to open Claude Code in the project where she ran the command, run `/mcp`, and turn the connector on. If her MCP settings or her organization's policy block it, she checks the `deniedMcpServers` and `allowedMcpServers` settings or asks her administrator.